The maker of a recipe-scaling app wants to choose where Claude runs each request. Before writing code, she asks whether this works with any model and how the feature is classified for data handling.

The feature is data residency on Claude Platform. It covers where inference runs (the `inference_geo` parameter) and where data is stored (workspace geo). Only select models support it: Claude Opus 4.6, Claude Sonnet 4.6 and newer models such as Claude Opus 5.6 and Claude Haiku 5.5, with the exact list depending on the platform. Older models reject a request containing `inference_geo` with a 400 error.

As for data handling, data residency is eligible for zero data retention, although restrictions apply to the models that Anthropic classes as Covered Models. It is also eligible for HIPAA readiness.